Paolo needs to gather eight people from different departments for a product launch in Claude, and the company directory has no such team. He also wants to rename "Sales-EMEA", which came from the directory.

As a parent admin under centralized management (in beta on Enterprise plans), he uses the Groups tab of the parent organization console at admin.claude.com. It shows every group with its member count, and he can filter by source and search by name. For the launch, he selects "Add group" to create a group by hand, then opens it to rename it or to add and remove members by name or email. A group is deleted from its actions menu.

"Sales-EMEA" carries a SCIM badge, meaning it is synced from the directory. He can open it to see its members, but its name and membership come from the identity provider.